Last spring, Marta finished Anthropic's "AI Fluency: Framework & Foundations" course. She liked the ideas, but she runs a two-chair hair salon with a thin budget and clients who notice every change. She is wondering how those concepts carry over to a shop like hers.

Her next step is the Claude Academy course "AI Fluency for small businesses." It builds on "AI Fluency: Framework & Foundations" and adapts that work specifically to the small business setting. Three things create unique considerations for AI collaboration in that setting: limited resources, business accountabilities, and customer experience. Marta's tight budget and attentive clients match two of them directly. The course also draws on research with small business professionals about their actual needs, concerns, and aspirations for adopting AI.